`"read_write"` and `"read_only"` are the two values of `access` on a Claude Managed Agents `memory_store` resource, the `resources[]` entry that attaches a memory store (public beta, text documents that persist across sessions). Omitting the field yields `"read_write"`, under which the agent can create, edit and delete files in the store. With `"read_only"`, a cloud sandbox makes the mount read-only at the filesystem level. A self-hosted sandbox enforces it through the worker's `write` and `edit` tools and the upload path, so `bash` can still alter the local copy.